Claude Tag sets up a recurring metrics report from a single Slack message. This fits a team that checks the same numbers every morning. An example request:

```text
@Claude every morning at 8, post yesterday's key metrics as a chart with a two-line summary of anything unusual.
```

That one message establishes the schedule. Reports that draw on warehouse metrics require a data warehouse connection on the channel, for example BigQuery or Snowflake.